`site_outbound_calling_rule` is the resource name in every site-level Zoom Phone outbound calling scope. The Zoom plugin's granular OAuth scopes reference in anthropics/knowledge-work-plugins combines it with four actions, read, write, update and delete:

```
phone:read:site_outbound_calling_rule:admin
phone:write:site_outbound_calling_rule:admin
phone:update:site_outbound_calling_rule:admin
phone:delete:site_outbound_calling_rule:admin
```

All four also exist with a `:master` suffix instead of `:admin`. Together they cover the site-level endpoints for outbound calling countries and regions and for exception rules.